A backend developer for an online bookshop is sketching the pieces her app needs: a relational database for orders, a fast in-memory cache, persistent disk space and somewhere to store cover images. She wonders whether these can sit next to her code instead of being scattered across several vendors.

On Railway, the cloud provider whose listing appears in the Claude Marketplace, they can. Railway says it runs the full stack, with Postgres, MySQL, Redis, MongoDB, volumes and S3-compatible buckets placed alongside a developer's services on private networking. For the bookshop, that could mean Postgres or MySQL for orders, Redis for the cache, a volume for disk storage and an S3-compatible bucket for the images, all sitting beside her own services on Railway's private network.